Dozens of federal sources, among them Treasury, the Census Bureau and BLS, stand behind the answers that one Claude marketplace listing promises. Raw figures are only part of the offer, since extra context comes with them so that Claude can interpret and explain what the numbers mean. These claims come from the listing for the USAFacts Government Data Connector, which connects Claude to data organized and maintained by USAFacts.